Seeing a whole endpoint estate (every device that an organization manages) in real time and within seconds is one of the capabilities claimed for Tanium Cloud on its Claude Marketplace listing. The broader claim there is aimed at operators in IT and in security: whatever the scale, Tanium offers them visibility that is accurate and real-time, plus control over each endpoint at machine speed.